Streaming with server-side fallback, the Claude API beta that retries refused requests on another model, needs two precautions. First, a refusal that arrives while a tool-use block is open isn't retried, so retry it yourself and redeem the fallback credit. Second, `message_start` is not a reliable record of the model after a fallback partway through the stream, because it has already named the requested model. Read `to.model` from the last `fallback` block instead.